A ticketing site expects a surge of support chats when a big concert goes on sale. Its developer throttles calls to the Claude API with one fixed ceiling, copied from a friend at another company. He applies it to both Claude models that the site uses.

That number may be wrong in two ways. Claude API rate limits vary by tier, so the friend's limit need not match his own. They also vary by model, so one ceiling need not be right for both models.

The fix is to look up the current values for his tier and for each model, then set the throttle per model. Anthropic publishes them here:

```bash
curl https://platform.claude.com/docs/en/api/rate-limits.md
```

He checks the page again before the sale, since it carries the current figures.